After twenty minutes of scrolling through one configuration file, the developer of a hotel housekeeping scheduler still can't find where to restrict the agent's network access or cap its spending. She expected a single security block.

Claude Managed Agents (beta) places its security settings on several different objects:

| Object | Setting |
| --- | --- |
| Environment | `networking.type` |
| Each environment variable credential in a vault | `injection_location`, `networking` |
| Each web tool | `allowed_domains` |
| Each tool | `permission_policy` |
| Agent toolset | `default_config.enabled` |
| Each session and each deployment | `budget` |

Her network restriction therefore belongs on the environment, and her spending cap on the sessions and deployments, where the amount is in cents. The environment's network limit applies to cloud environments, and environment variable credentials aren't available with self-hosted sandboxes. On Amazon Bedrock, some of these settings are unavailable or have other defaults.